A catering quote tool asks Claude Sonnet 5.6 for quantities and drops the answer straight into a form field, so the reply must be a bare number. The developer tacks the format instruction on after the question and finds that some totals are wrong.

Order matters in this case on the Claude API. When a question asks Claude Sonnet 5.6 for only a number, the developer's instruction should come before the question in the user message, or the model might miscalculate. The instruction stays in the user message and is simply moved to the front:

```json
{
  "role": "user",
  "content": [
    { "type": "text", "text": "Reply with only a number." },
    { "type": "text", "text": "How many trays are needed for 137 guests at 12 servings per tray?" }
  ]
}
```

This guidance is specific to Claude Sonnet 5.6 and to number-only questions.